# Cost memo: three proposed savings on Claude API thinking, evaluated

Our research assistant calls the Claude API with thinking `display` set to `"summarized"`. Thinking blocks are the response blocks that hold Claude's reasoning. Three ideas for lowering the bill came up.

**Proposal 1: forecast spend from the length of the visible thinking. Rejected.** The `thinking` field shows only a summary of the key ideas, and output tokens are counted on the full reasoning behind it. A separate model produces that summary, and the model that reasoned never receives it.

Sampling the start of a summary would mislead us further. On Claude Opus 4.6, Claude Sonnet 4.6, Claude Opus 4.5 and Claude Haiku 4.5, the opening lines are richer than the remainder. Timing also depends on the model: a summary either streams during the thinking or, as on Claude Opus 5.6 and Claude Sonnet 5.6, shows up after the reasoning in the block finishes.

**Proposal 2: remove thinking blocks whenever we route a conversation to a different model. Rejected.** Blocks that the new model is unable to read are dropped by the API free of charge, so removal saves nothing there, and doing it ourselves costs us a fallback credit. For ordinary follow-up user turns, sending blocks back is also the recommended practice. The API decides per model which blocks stay, and we pay only for those.

**Proposal 3: trim old thinking from long histories. Permitted within limits.** Outside a tool loop, thinking from earlier turns can be left out. Two restrictions apply:

- A block that sits between two blocks we retain has to stay.
- A run of consecutive thinking blocks can't be edited, reordered or partly dropped. Any of those changes produces a 400 error.

Shortening the text of individual blocks in a run counts as editing, so that variant is ruled out.